**Console values for connecting Claude Desktop to Salesforce's MCP server**

Claude Desktop reaches Salesforce's hosted MCP server at `https://api.salesforce.com/platform/mcp/v1/platform/headless` over **Streamable HTTP**, through an entry named `salesforce`. OAuth is set to **Bring your own client**, with the registered Salesforce agent's Consumer Key as Client ID, `["https://login.salesforce.com"]` as Authorization server and `localhost` as Callback host. In the Enterprise Admin Console, an admin opens **Organization settings** on claude.ai, goes to **Connectors** under **Desktop 3P**, creates the entry with **Add → Blank** and finishes with **Save changes**, all under **Managed MCP servers**.